The catalog refresh reference of the seo-ai-visibility skill, part of Anthropic's small-business plugin, sets a limit on what Claude may put into product schema markup (structured data describing a store's products). Its rule reads: "Only mark up what is true and visible: price, availability, brand, SKU, and ratings that come from real reviews on the page." A rating qualifies only when real reviews shown on the page are behind it.